**MCP Inspector subscription badge says `Not acknowledged`. Will it fix itself if I wait?**

No, the Inspector does not retry in this state. The badge belongs to modern-era connections (MCP revision 2026-07-28), where clicking **Subscribe** on a resource sends `subscriptions/listen` and the server confirms the subscription by sending `notifications/subscriptions/acknowledged`. `Not acknowledged` appears when the server answers the listen request with a plain result and that acknowledgement notification never arrives.

Don't confuse it with `Reconnecting...`, which shows after a stream drops and does involve the Inspector re-sending `subscriptions/listen`. For `Not acknowledged`, look at how your server handles the listen request and why it skips the acknowledgement.